# Code review: parsing a flagged-message read in Python

This script reads a flagged message on Claude Platform through the Safety Cases API (beta, part of the Compliance API), which serves the messages listed in Safety Cases that Anthropic sends for investigation.

```python
import json
import anthropic

client = anthropic.Anthropic()
item = client.beta.compliance.review.items.retrieve("msg_01XFDUDYJgAACzvnptvVoYEL")
data = json.loads(item.to_json())

if data["read_reason"]["type"] != "safeguards_review":
    raise ValueError("unexpected read_reason")

author = data["actor"]["email_address"].lower()
reply = data["details"]["content"]["response"]["content"]
```

**The call is right.** `retrieve` takes the message's `item_id`. The result is a `compliance_review_item` with `item_id`, `organization_id`, `created_at`, `content_expires_at`, `workspace_id`, `actor`, `user_profile_id`, `read_reason`, and `details`. For a message, `details` has `type` `message` plus `message_id`, `model`, `content`, and `content_unavailable_reason`.

**Remove the `ValueError`.** `safeguards_review` is one example value. Anthropic can add `read_reason` types, and likewise `actor` and `content_unavailable_reason` types, so the script should accept ones it doesn't recognize.

**The `author` line has three problems.** It assumes `actor` is a `user_actor`, though `actor` can be another type or `null`. It calls `.lower()` on `email_address`, which is always `null` in an organization with no parent organization and may be `null` elsewhere. The name also misleads: a `user_actor` identifies the account, not whoever wrote the prompt.

**The `reply` line can crash.** `details.content` holds the stored `request` and `response`, but `response` is `null` if none was stored.

Suggested replacement for everything after `data`:

```python
actor = data["actor"]
account_email = None
if actor and actor["type"] == "user_actor":
    account_email = actor.get("email_address")

content = data["details"].get("content") or {}
response = content.get("response")
reply = response["content"] if response else None
```